**Q: Claude Haiku 5.5, prompts around 150k tokens, `inference_geo: "us"`. Does the US surcharge stack with long-context pricing?**

Yes. Claude Haiku 5.5 has higher long-context prices for prompts over 100,000 tokens, and the 1.1x multiplier for US-only inference applies to those higher prices too. With a 150,000-token prompt and `inference_geo: "us"` on the Claude API, take the long-context rate and multiply it by 1.1 when you estimate cost.

The `inference_geo` parameter controls where model inference runs, and `"us"` restricts it to US-based infrastructure. If you send the same request with `inference_geo: "global"`, the 1.1x multiplier doesn't apply, although a prompt of that size still falls under Claude Haiku 5.5's pricing for prompts over 100,000 tokens.